To learn what a server lets it watch, a Model Context Protocol client reads a result with `resultType: "complete"` and an `events` array. Every entry gives a `name`, `description`, `delivery` modes, an `inputSchema`, a `payloadSchema` describing the `data` of delivered events, and possibly `_meta`. When `nextCursor` is present, further pages remain, with the semantics of `tools/list`, and the optional params select a page:

```jsonc
{ "cursor": "..." }
```

SEP-3415 (2026-10-05, Final), the MCP Events extension for revision `2026-07-28` onward, names this request `events/list`.